`BetaManagedAgentsAgentToolConfig` and `BetaManagedAgentsAgentToolConfigParams` are two union types in Anthropic's beta Managed Agents API. The first is the configuration for a specific agent tool, and the second is a configuration override for a specific tool within a toolset. Each union has eight per-tool members, among them types for the bash, edit and read tools.

```
BetaManagedAgentsAgentToolConfig = BetaManagedAgentsBashToolConfig or BetaManagedAgentsEditToolConfig or BetaManagedAgentsReadToolConfig or 5 more

BetaManagedAgentsAgentToolConfigParams = BetaManagedAgentsBashToolConfigParams or BetaManagedAgentsEditToolConfigParams or BetaManagedAgentsReadToolConfigParams or 5 more
```